**What Makes a Claude Skill Well Scoped**

A skill is a set of written instructions that Claude opens when a job matches it. Claude Academy's AI Fluency for Scientists (beta) course calls scoping one "a bit of an art" and gives three qualities to aim for.

A well-scoped skill is *useful*: it handles something you need, and need often. It is *a good use of what AI can do*: it draws on strengths such as reading, sorting, reshaping and drafting. It is also *verifiable*: you have a way to check that the result is right.

Size is flexible. A skill may cover a single step, or it may bundle several steps that belong together. When you need ideas, start with the jobs you repeat most often.

Two laboratory examples from the course show the qualities at work. The "run clean-up" skill takes a plate-reader export and produces a table with the columns well, sample, replicate and value. It flags any replicate that differs from the others by more than 20%, adds one summary row per sample, changes no values, and lists any rows it couldn't place. A scientist needs this after every run, reshaping and flagging are slow by hand and quick for an AI, and the values can be spot-checked against the export.

The "bench sheet" skill starts from a protocol and a number of samples. It gives the volume of each reagent with 10% extra and shows the arithmetic. The job comes up before every experiment, an AI can read a protocol and scale it, and the visible arithmetic lets the scientist check each line.